`.claude-plugin/marketplace.json` is the file that defines a Claude Code plugin marketplace, meaning a catalog of plugins. For a third-party marketplace, one run by a plugin's author instead of Anthropic, the file normally sits at the root of a GitHub repository. That arrangement is the usual form such a marketplace takes. Anthropic does not review third-party marketplaces, which makes "Plugin security and trust" the guidance to read before adding one.